**The browser host: user, root filesystem, mounts**

The browser host is the container or VM where the browser runs when Claude operates it through the beta browser toolset in the Python or TypeScript SDK. Each session gets a dedicated host with minimal privileges. Inside it, the browser runs as a non-root user, and the root filesystem is read-only if the browser tolerates that. The only permitted host mounts are the upload and download directories you configured, if there are any. Other tools that Claude can call must not share its filesystem.